# Questions and answers before writing to Grafana's HTTP API

The answers draw on the Grafana endpoint reference in the grafana-api skill, which belongs to the grafana plugin in anthropics/claude-tag-plugins.

**What can each service account role do?**
Grafana has three. `Viewer` can read dashboards and run datasource queries. `Editor` can create and edit dashboards, annotations and silences. `Admin` handles users, datasources and service accounts. On specific folders, folder-level permissions can allow more or less than the org role does.

**Should a script use UIDs or numeric IDs?**
The reference says to prefer UIDs, the string identifiers that newer endpoints use; numeric IDs belong to older endpoints. A UID survives dashboard export and import across instances, and a numeric ID does not. Dashboards, folders and datasources have both kinds, and for them the `uid/` path is the one to use.

**Is there one time format for every call?**
No. Some endpoints use millisecond epoch, some unix seconds and some RFC-3339.

**What goes into a new alert rule?**
The request is `POST /api/v1/provisioning/alert-rules`, and the reference lists its body fields in this shorthand:

```
{"title","folderUID","ruleGroup","condition","data":[{"refId","relativeTimeRange","datasourceUid","model":{...}}],"noDataState","execErrState","for","keepFiringFor","labels","annotations"}
```

Each entry of `data` carries its own `refId`, `relativeTimeRange`, `datasourceUid` and `model`.

**Does `PUT /api/v1/provisioning/policies` merge changes into the existing routing?**
It does not. That endpoint holds the notification routing tree, and a `PUT` replaces the whole tree. The reference advises calling `GET /api/v1/provisioning/policies` first.